**Running a huge migration without babysitting it**

*Q: I need to migrate several hundred files to a new API, and one Claude Code conversation going file by file is painfully slow. Can it fan out to lots of agents in parallel, and do I have to write that orchestration myself?*

A: What you want is a dynamic workflow. In Claude Code, that term means a script that runs many subagents at once, and large migrations and codebase-wide audits are the kind of job it suits. You don't author the script. Describe the task, and Claude writes the script for it. The workflow then runs in the background, so you can carry on with other work while the subagents get through the migration.